When someone working in Claude needs an agent to draw on worker and organization information and then act in Workday, the agent's reach matches what that particular person is allowed to see. Within that boundary, Sana and any other enabled agent can use the information and go on to complete supported Workday actions. The link that makes this possible is the Claude marketplace connector called Sana from Workday.